Yuki operates a Kubernetes cluster with tight outbound rules. She runs a diagnostic on the pod that proxies her team's Claude Code sessions, sees one line about an update host fail, and starts drafting a firewall change request.

The pod runs the self-hosted Agent Proxy, and the diagnostic is its `doctor` health check. In Kubernetes, it is run inside the proxy's container, as the proxy's account and by the full path of its `claude`:

```bash
claude self-hosted-agent-proxy doctor
```

The update-host line of `doctor` fails when the pod can't reach `downloads.claude.ai`, and that failure is expected. Yuki can drop the request and read the other lines. She can also use the other two health checks, the `/readyz` endpoint and the proxy's log.